Finding the day on which a claude.ai project's cost jumped requires daily rows instead of one figure for the month. A Claude Enterprise organization can keep its existing Usage and Cost Analytics API request, grouped by project, by project tag or by both (beta), and add one setting. That setting is `time_bucket_width` with the value `1d`. Its spelling depends on the SDK: `TimeBucketWidth` for C# and Go, `timeBucketWidth` for Java and PHP.